Priya leads backend work at a logistics startup. Last week she split a large refactor among several Claude Code workers running side by side, and her token usage jumped well beyond that of a normal session. She suspects a billing error.

The jump follows from how agent teams work in Claude Code. An agent team spawns multiple Claude Code instances, called teammates, and each one keeps its own context window, the text that an instance processes as it works. Token usage therefore scales with two things: the number of active teammates and how long each one runs. When teammates run in plan mode, agent teams use approximately 7x more tokens than standard sessions.

Before her next refactor, Priya can anticipate the cost by asking how many teammates will be active and how long each will need.